After streaming a Claude API response in PHP, an application often needs the whole message: tool input in parsed form, the stop reason and the usage figures. Concatenating the stream's deltas (its partial updates) by hand is the wrong way to get it. The Claude PHP SDK provides a class that builds this final message from the events, `MessageAccumulator`, imported as follows:

```php
use Anthropic\Lib\Streaming\MessageAccumulator;

$accumulator = MessageAccumulator::forMessages();
```